**Marking end customers as ZDR-eligible fails, but the payload looks correct. How do permission problems show up?**

Access issues on the user profile update for zero data retention (ZDR), `POST /v1/user_profiles/{id}`, appear under three statuses:

- `400` can mean that your organization has no access to Anthropic's eligibility list.
- `403` means that the credential lacks the developer role or higher, or that your organization can't mark end customers.
- `503` means that Anthropic couldn't check your access, so try again.

When the organization can't mark end customers, check that your company accepted the Platform Zero Data Retention terms. Also check that the credential belongs to the organization that serves those end customers.